A procurement officer at a media company has a request from the design department to purchase a tool for AI-generated images and video. The company already has a spending commitment with Anthropic, and he wants to know whether this purchase can count toward it. For fal, the generative media platform behind the Claude-powered fal Agent, the answer is yes. fal is available through the Claude Marketplace, and its listing says: "If you have an existing Anthropic commitment, you can apply it here." The condition is that the organization already has such a commitment, which his company does. The listing also invites buyers to contact the team to find the right path for their organization, which is his next step.